**Q: Listing vault credentials with the Anthropic Terraform provider: what do I get back for each credential?**

The `anthropic_beta_vault_credentials` data source in the `anthropics/anthropic` provider (public beta) returns its results in a read-only list called `items`. Each item carries these attributes:

- `id`: the credential's unique ID, of the form `vcrd_...`
- `display_name`: a human-readable name for the credential
- `vault_id`: the identifier of the vault the credential belongs to
- `metadata`: a Map of String holding arbitrary key-value pairs
- `auth`: the credential's authentication configuration
- `created_at` and `updated_at`: timestamps in RFC 3339 format
- `archived_at`: when the credential was archived, null if it is not archived